**Why a batch results file is parsed line by line**

A parser for Claude Message Batch output should work one line at a time, since each line is its own valid JSON object covering exactly one request. Inside it are `custom_id`, the identifier given at submission, and `result`, shaped for a success like `{"type":"succeeded","message":{...}}`. The parser should expect the API version of the request that created the batch. This line-delimited format is `.jsonl`.